Three questions sit on the whiteboard of a team making a legal-research assistant on the Claude API. What does it look like when a request is turned down? Can a different model pick the request up? And does the turned-down request carry anything that matters when trying again? The team has been treating these as one vague problem called "errors."

Claude Platform treats them as three related features. A refusal is the response to a refused request. Fallback is the handing of that request to another model, either on the server or on the client. Fallback credit concerns a credit token that a refusal can have and that a retry redeems. Anthropic documents fields, rules and limits for each of the three, so the team should match each whiteboard question to its feature and build against that feature's rules.